**Q: Numbers on the Arborgold migration with Caylent Accelerate?**

According to Anthropic's Caylent case study, Arborgold's move from SQL Server to Amazon Aurora PostgreSQL finished in about 220 hours with Accelerate, Caylent's Claude-based agentic delivery system. Translated by hand, the work ran to roughly 2,600 hours. The case study reports this as a 90% cut in engineering hours on an estate of 2,500 stored procedures.

Two more figures were given. Active procedures were translated 66% faster than with the general-purpose AI tools tried without Accelerate. Arborgold's projected database costs fell 77%.